`claude-mythos-5-1` is the common core of every Claude Mythos 5.1 model ID, and only Amazon's two platforms put anything in front of it.

| Prefix | Full ID | Used on |
| :-- | :-- | :-- |
| none | `claude-mythos-5-1` | Claude API, Microsoft Foundry, Claude Models on Google Cloud (Google managed and Anthropic managed) |
| `anthropic.` | `anthropic.claude-mythos-5-1` | Amazon Bedrock |
| `global.anthropic.` | `global.anthropic.claude-mythos-5-1` | Amazon Bedrock (bedrock-runtime) |

The model itself is available to verified organizations only.